Mei's test went well: she connected from Claude Desktop to a newly prepared Linux server and saw no complaint. She plans to use that as her acceptance test for the rest of the fleet.

A quiet connection isn't enough. When administrators preinstall the remote server and Claude Code for SSH remote sessions in `/usr/libexec/claude-desktop-ssh`, they have to check the folder's conditions themselves, because Claude Desktop doesn't find every fault. Mei's list covers:

* **Owner and mode**: root owns both files and every parent folder, and no group or other account can write to them.
* **Kind of file**: regular files, without setuid, setgid, file capabilities or symbolic links.
* **Name**: the remote server's folder and the Claude Code file are named for their versions.
* **File system**: local disk or the container's image, not a network share.

If one isn't met, users can get the card "Ask your admin to check Claude's installation".